On Monday, a brewery's developer sets the reply mode for the distribution channel through the Claude Tag API. On Wednesday, a sales lead changes it by hand, and the developer's value is gone even though manual edits were supposedly locked.

This is how Claude Tag read-only mode is meant to work. The mode refuses only some manual changes in claude.ai and Slack, and `reply_mode` is one it allows. When an allowed manual change meets a value set through the API, the later change wins, so Wednesday's edit replaced Monday's. Turning the mode off would widen the gap, because people can then replace any setting or any Bundle attachment. The developer can keep the mode on and treat allowed settings as values that may differ from what the code last wrote. The Claude Tag API is a beta for Claude Enterprise organizations only.